An access token should leave your OAuth server only after you know who issued the incoming JWT, that its signature, type, audience and time window are valid, and that the resource, caller and scope are allowed. You also confirm your own `aud_tenant` identifier if you use one, and that the JWT isn't a replay. Together these make up the ten required checks on a workload authorization grant from Claude Managed Agents, a beta feature available by request.